One automated test keeps failing at a farm-equipment rental company. The request declares the newer code execution tool version, `code_execution_20260521`, and the test expects responses to echo that name when Claude's script checks tractor availability. They never do.

The test is wrong, not the integration. In programmatic tool calling on the Claude API, where a supported model such as `claude-opus-5-6` calls tools from code, response blocks always tag the caller as `code_execution_20260120`, whichever version the request declared:

```json
"caller": {
  "type": "code_execution_20260120",
  "tool_id": "srvtoolu_abc123"
}
```

The tool definitions can stay as they are too. The `allowed_callers` field, which lists the contexts that can call a tool, accepts both `"code_execution_20260120"` and `"code_execution_20260521"` and treats them as interchangeable. A request using either tool version satisfies a tool that lists either caller. The fix is to assert on `code_execution_20260120`.